**Q: How do I see an agent's version history from TypeScript? And is there a special version type I should import for the result?**

The Anthropic TypeScript SDK lists an agent's versions through a beta method nested under agents:

```ts
client.beta.agents.versions.list(agentID, { ...params })
```

Pass the agent's ID as the first argument and a params object as the second. The call sends GET /v1/agents/{agent_id}/versions.

As for the type, the result is not a version-specific one. The method returns `BetaManagedAgentsAgentsPageCursor`, which is exactly what `client.beta.agents.list({ ...params })` returns when it lists agents with GET /v1/agents. A function annotated to accept the result of the agent list therefore accepts the result of the version list as well.